A telecom support team deploys a slimmer system prompt at midday, and chats already in progress pick it up on their next turn. Those customers then wait longer for a reply to begin. On the Claude API, a change to the tools, or an edit to anything already sent, can restart the prompt cache, which loses the saving from reading a cached prefix.

Input-reduction changes carry this risk. Removing unused instructions, deferring content with tool search or skills, and adding a tool that returns only the needed fields all edit the request's `system` or `tools`. They should be made between conversations: open chats keep their existing configuration and new chats get the slim one. If an instruction must reach a chat in progress, a mid-conversation system message is the append-only alternative to rewriting `system`.